Having lost last week's logs, the developer of a screenplay feedback tool hopes to recover an old system prompt. The tool asks the Claude API to compare each request with the previous one, so the developer figures that a copy of the text must be sitting there.

No such copy exists. Cache diagnostics, the feature that explains prompt cache misses, stores a fingerprint for each request that includes the `diagnostics` object. A fingerprint contains only hashes and token-count estimates, never raw prompt content. Fingerprints are retained for a limited time, are scoped to the organization and workspace, and are not used for any other purpose.

The feature reports where two consecutive requests diverged, such as the system prompt or the tools. To see the exact wording that changed, the developer needs the application's own record of its prompts.